A test that asserts on the wording of an advisor model's guidance could pass when Claude Opus 4.8 was the executor and the advisor, for example Claude Opus 4.8 itself, answered in plaintext. That test has to go when the executor becomes Claude Fable 5.2, as does any other code that reads the guidance. With the beta advisor tool, Claude Fable 5.2 accepts only Claude Fable 5.2 or Claude Mythos 5.2 as advisor. Both encrypt their advice and return it in a block the client can't read, named `advisor_redacted_result`.